Aiko is writing a small tool that lets Claude Code query her lab's sample inventory. It changes daily, sometimes crashes, and its configuration holds her own access token. She had planned to add it to the repository and remember never to commit that file.

She can skip that workaround. Her tool is an MCP server, meaning a Model Context Protocol server that exposes a system to Claude Code, and local scope suits it. Local scope is meant for personal development servers, experimental configurations, and servers with credentials you don't want in version control. Aiko's server matches all three.

A local-scoped server loads only in the project where she adds it, and Claude Code keeps the entry in `~/.claude.json` in her home directory, outside the repository. Local is the default for `claude mcp add`, so she can omit the scope option or pass `--scope local` explicitly.